During month-end close, a staff accountant's colleagues are still entering invoices and payments. He worries that if he asks an AI assistant about balances, it will answer from a copy made hours earlier. His team keeps its general ledger in Rillet and is looking at the Rillet plugin for Claude. The plugin's listing in the Claude marketplace answers his concern with this claim: "Rillet runs on live data, not synced snapshots, so you get a real-time view of your books". A synced snapshot is a copy of data taken at one moment, which can fall behind later changes. By the listing's account, Rillet works from the current records instead, so what he sees reflects the books as they stand when he asks.